Mid-conversation system messages and server-side context management are the features to use on Claude models with preserved thinking when a running conversation needs to change. They take the place of editing earlier messages, rebuilding the system prompt or tools, and summarizing earlier turns in place. Those client-side edits invalidate every later thinking block (the response content carrying Claude's thinking), and the Claude API request can get a 400 error.